Curators at a museum let an agent fill in loan requests on other institutions' websites. Their approval dialog reads "Allow this action?" and nothing more, so they click yes without knowing what they allowed.

The agent uses the browser toolset, in beta in the Claude Python and TypeScript SDKs, with `claude-sonnet-5`. Its `confirm` callable runs before each call, and when it asks a person it should display three things: the member (the action's name), the URL of the page, and the call's input. The URL and the input can both carry text from the page, so every character outside printable ASCII gets escaped first.

```python
import json

def confirm(context) -> bool:
    url = json.dumps(context.tab_url, ensure_ascii=True)
    detail = json.dumps(context.input.to_dict(), ensure_ascii=True, indent=2)
    return ask_user(f"Allow {context.member} on {url}?\n{detail}")
```

Here `ask_user()` is the museum's own dialog, returning `True` or `False`.